Promoting a Claude Enterprise member to a different role through the Admin API often starts with checking what each role permits and looking up the person. Those lookups, along with listing invites, fall under `read:members`. The role change itself needs `write:members` on the Enterprise Admin API key, the scope that also sends and withdraws invites, removes members, and offers the beta ability to sign members out everywhere.